**What the Linear plugin does**

The Linear plugin for Claude Code covers four kinds of work in the Linear issue tracker: creating and managing issues, managing projects, updating statuses, and searching across a user's Linear workspaces. According to its listing in the Claude plugin marketplace, these actions keep the software development workflow in sync, and all of them can be done without leaving the terminal.